**Design note: laying out credentials in a per-user vault**

Our product runs on Claude Managed Agents (beta) and creates one vault, a collection of third-party credentials, for each end user. Several platform constraints shape how we fill it.

**Capacity.** A vault accepts at most 20 credentials. We count the MCP servers and environment variable secrets a user's agent needs against that ceiling before adding integrations.

**Keys.** Each credential has an identifying key: `mcp_server_url` for MCP credentials and `secret_name` for `environment_variable` credentials, whose secrets replace a sandbox placeholder at egress. No two active credentials in a vault may share a key, and an attempt to create a duplicate gets a 409. A second credential named `NOTION_API_KEY` therefore cannot be added while the first is active.

**Renames.** The keys cannot be edited. Moving to a different server URL or variable name means archiving the old credential and creating a replacement, so we settle on names early.

**Permissions.** Any action a stored API key allows is open to the agent. We request keys limited to the agent's task, since broader ones enlarge the harm that unexpected behavior could cause.

**Token exchanges.** The platform substitutes secrets only on the way out and does not redact what comes back. If the agent's client used a stored secret to obtain a session token, through an OAuth client-credentials grant for instance, that token would land in the sandbox in readable form. Our backend performs such exchanges itself and stores the resulting token in the vault.